**Q: For a simple yes/no router on Claude Haiku 5.5 I don't want any reasoning step. I've never touched `effort`. Can I still disable thinking?**

Yes. The `effort` parameter on Claude Haiku 5.5 defaults to `medium`, and thinking can be disabled at effort `high` or below, so your untouched default qualifies. Send this in the request:

```json
"thinking": {"type": "disabled"}
```

You do need to send it, because thinking is on by default for Claude Haiku 5.5. When thinking runs, adaptive is the only mode this model offers, and the manual `budget_tokens` setting from Claude Haiku 4.5 returns a 400. Effort levels go from `low` through `max`. If someone later raises effort above `high`, `{type: "disabled"}` is no longer accepted, so change the two settings together.